**I'm writing a QA script for connector sign-up. What result should each run on the claude.ai test page give?**

**Answer:** For the beta **Continue with Claude** flow, script three runs and a teardown:

1. **Connect**, then **Continue with Claude**: you see the same pages as on your test server.
2. Log out of your product, click **Test again**, then **Continue with Claude**: you reach the same account as in run 1.
3. Log out again, click **Test again**, then **Use a different login**: your login page appears. Click your Claude sign-in button, and you reach that same account.

Complete the connection in every run. For teardown, remove the connector from Claude, delete the account that the test created in your product, and log out.